**Q: Where does the litigation-legal `/legal-hold` skill get its matter details and house style from?**

The skill, part of the Litigation Counsel plugin in anthropics/claude-for-legal, loads three files under one directory:

```
~/.claude/plugins/config/claude-for-legal/litigation-legal/
```

The first is `matters/_log.yaml`, which supplies the matter's log row with its `legal_hold` fields and status. The second is `matters/[slug]/matter.md`, where the slug names the matter; it provides the counterparty, the facts, and key custodians taken from `internal_owners`. The third is `CLAUDE.md`, which holds house style: the pointer to the litigation hold template, the privilege marking, and escalation norms.